`ccr_agent_proxy_credential_updated` is the Compliance API activity recorded when the settings of a Claude Code agent proxy credential are updated. An update can change two things only: the display name and the allowed host patterns. It cannot touch the secret material, which is the value that the proxy injects into requests Claude Code sessions send to approved external services. Replacing the secret requires a rotation, which appears in the feed as `ccr_agent_proxy_credential_rotated`.